**Capping developer spend on a Claude apps gateway**

Spend caps for a Claude apps gateway are created through its admin API and don't appear in `gateway.yaml`. The endpoint is `/v1/organizations/spend_limits`, a mirror of the Anthropic Admin API, and the gateway enforces spend per developer on `/v1/messages`. Neither the endpoint nor the enforcement is active unless the configuration includes an `admin` block. That block holds `write_keys` and `read_keys` (each entry an `id` and a `key`), `admin_groups` and `blocked_message`.

```yaml
admin:
  write_keys:
    - { id: terraform, key: "${GATEWAY_ADMIN_WRITE_KEY_TF}" }
  admin_groups: [platform-finops]
```